**`error.details.error_code` after a failed EFS attach**

`error.details.error_code` holds the reason an Admin API request failed to attach a Google Cloud Storage bucket for Enterprise Frontier Safeguards (EFS, beta). With a documented attach code, nothing changes unless the `message` lists changes that were saved. `storage_not_attachable` means the bucket isn't activated, or `external_storage_id` doesn't name External Storage (Anthropic's record of a bucket) in your organization. Activate or correct the ID and resend; if the `message` gives another reason, contact your Anthropic account team. `storage_profile_mismatch` means bucket and workspace must share a user profile or both have none, so do what its `message` says.